A game studio's release manager, Farah, wants Claude sessions to start test machines and update serverless functions. She plans to open access today and tighten permissions next sprint.

The order needs to be reversed. Her studio runs Claude Code's self-hosted Agent Proxy, where calls through an `aws_credentials` or `gcp_access_token` entry run as the proxy's own cloud identity. Before listing services that manage VMs or deploy or run code, such as EC2, Lambda, ECS, and Compute Engine, in the entry's `allowed_hosts`, she must apply the AWS permission limits or Google Cloud role limits to that identity.

On Google Cloud, for example, the identity gets no Owner or Editor role and no role that grants roles or creates service account keys. On either cloud, it must not manage VMs or deploy or run code in any account or project that has the proxy, its identity, its secrets, a runner, or the orchestrator.